**Example usage of `anthropic_federation_rule`**

The example usage for `anthropic_federation_rule`, in the public beta Anthropic Terraform provider, shows a deploy-pipeline rule with placeholder IDs. Its `match.claims` map pins four claims of the verified JWT: `event_name = "push"`, `ref = "refs/heads/main"`, `repository_id` and `repository_owner_id`. The rule grants the scope `workspace:developer` to a service account target in one `workspace_id`.

```terraform
resource "anthropic_federation_rule" "example_federation_rule" {
  issuer_id = "fdis_01SDCCSbTxrXDpWc1phhtcfK"
  match = {
    claims = {
      event_name          = "push"
      ref                 = "refs/heads/main"
      repository_id       = "123456789"
      repository_owner_id = "987654321"
    }
  }
  name        = "prod-deploy-pipeline"
  oauth_scope = "workspace:developer"
  target = {
    service_account = { service_account_id = "svac_01SDCCSbTxrXDpWc1phhtcfK" }
  }
  workspace_id = "wrkspc_01AbCdEfGhJkLmNpQrStUvWx"
}
```